**Can we launch with EFS first and sort out the promptable classification afterward?**

Do it in the other order. Classify the offering before you serve end customers (your own customers) with Enterprise Frontier Safeguards (EFS) or with zero data retention (ZDR), where the distinction applies on certain models. A promptable offering lets end customers give Claude open-ended instructions and get open-ended output, while a non-promptable one reliably limits the instructions, the output, or both.

Two things depend on the answer: which end customers you can serve, and how many user profiles you need. If you can't settle the classification yourself, contact your Anthropic account team before you go live and treat the offering as promptable until you have an answer.